**Noteplan in the Claude Marketplace: An Overview**

Noteplan is a plugin in the Claude marketplace, found at claude.com/marketplace/plugins/noteplan. Its listing describes it in one line: "MCP server for interacting with the NotePlan app on macOS". Two similar names are involved. NotePlan, with a capital P, is the macOS app, and Noteplan is the name under which the MCP server is listed. The listing carries an "Add to Claude" link.

The first group of abilities that the listing claims concerns the content kept in the app. The server can read notes and tasks, create new ones, and edit existing ones. It can also arrange the structures around that content, namely folders, spaces and tags.

A second group reaches into scheduling. Calendar events and reminders can be managed through the server, and the listing says this happens by way of native macOS integration.

The listing ends its description with a statement about where the work takes place: "All operations run locally on your device." The word "all" covers every operation of the Noteplan server, so by the listing's account the editing of a task, the organizing of a folder and the management of a reminder are each carried out on the user's own device. These descriptions are claims made by the marketplace listing for Noteplan.